A role picker appears when an engineer at a ceramics manufacturer signs in to Claude's Console from the AWS Console. She usually clicks through without thinking, but today she is there to request Anthropic's safeguards program for an internal kiln-schedule assistant.

On Claude Platform on AWS, the choice matters. Applying for Enterprise Frontier Safeguards (EFS), which is in beta, requires the Admin role in the Claude Console, and that role is selected at the moment of signing in from the AWS Console. A second requirement applies if the company has earlier links: the applicant must hold the Organization Admin role in every Claude organization that the company already linked in the Verification Portal, the site for Anthropic program applications. She should select Admin at sign-in and confirm her role in each linked organization before starting.